**Help-desk instructions that no longer match the screen**

A support technician's onboarding guide tells new staff to confirm that Claude Desktop lists its connection as "Gateway". A new hire calls to say that he can't find that word and that his app shows a different label.

The label was renamed. Claude for Government release 2026.11.10.1 changed the name that Claude Desktop shows for its connection from "Gateway" to "Claude for Government". The new name appears on Claude Desktop 2.2553.0 or later.

The technician should update the guide so that staff on version 2.2553.0 or later look for "Claude for Government". Because the rename applies from that version on, it helps to ask callers which Claude Desktop version they run before deciding that a label is wrong, and to keep "Gateway" in the guide as the former name.